Changing one environment value looks like the fastest repair when sandbox code uses another organization's key: drop in an API key or access token from the organization that runs the session. Claude Managed Agents (beta) users should not do this, because the agent's budget, approvals and tool settings would not apply to the resulting calls. The call itself has to leave the `limited` sandbox, working or not. The same holds for the second category on the migration list, Claude API calls that fail with a key from any organization.